At a small software startup, the only technical writer has two problems. The product guides need a home that both customers and AI models can read, and long research chores keep eating her week.

Anthropic's "Powered by Claude" directory, a curated list of businesses that use Claude, has an entry for each. Mintlify is an AI-native documentation platform that helps teams create, maintain and scale documentation sites built for people and LLMs (large language models). It appears under Creative content and Business intelligence.

For the chores, there is SuperNinja, from NinjaTech AI, listed under Business intelligence. SuperNinja is an AI agent for work that has its own virtual computer, and its listing says it completes complex workflows from deep research to coding.